# One AI review run of scan-plugins, in order

This is the sequence that the scan-plugins GitHub Action (anthropics/claude-plugins-community) follows when it reviews plugin marketplace entries with Claude.

**1. Choose targets.** These are the external entries that changed versus `base-ref`, or every external entry when `scan-all-external: true` is set.

**2. Fetch.** Each target's pinned SHA is fetched into an isolated temp dir, under the same SSRF allowlist, quoting and `--` discipline as the validate-plugins action. Nothing is checked out for the review; files are read from git objects.

**3. Send.** `scripts/review.py` sends the policy prompt and all the plugin's files to Claude with no tools, so the model cannot read the runner, run anything or use the network. Up to 1.5 MB of text goes in one request. Zip archives of at most 4 KB appear as hex, and images, fonts and documents are listed without content. A larger plugin is split into up to 40 parts of at most 1 MB. Every file is in at least one part, and all parts include the file list and the manifests, hooks and MCP configuration at their usual paths. The plugin passes only if every part does. Parts are judged separately, so a problem visible only in two files of different parts can be missed.

**4. Parse.** The JSON verdict has only the five required fields of `policy/schema.json`; extras requested by a private prompt go into `violations`. Credential-shaped strings are redacted, and `::warning` annotations (`::error` with `fail-on-findings`) point to line numbers in `marketplace.json`. An entry that cannot be reviewed is listed as "not assessed" and fails the step under `fail-on-findings`.

**5. Summarize.** A step-summary table shows passes/violations and the network-calls/software-install flags.